After a memory in a memory store on Amazon Bedrock moves from `/drafts/plan.md` to `/final/plan.md`, code that stored a reference to it can still reach it, provided the reference was not the path. Retrieve, update and delete operations in the beta Managed Agents memory store API address a memory by a value that a path change leaves untouched. That value is the memory's ID, returned as `id` in the `BetaManagedAgentsMemory` object and passed to Update a Memory as `memory_id`.